**Briefing: the Booking.com plugin for Claude and the caution on its listing**

*What it is.* Booking.com appears as a plugin in the Claude marketplace on claude.com. A plugin in this marketplace is something a user adds to Claude, and its developer makes tools available through it. This one concerns accommodation: users can search for hotels, homes and other stays, compare them and find one, all directly in Claude. The "Add to Claude" button on the listing is the way to add it.

*What it exposes.* The list of tools on the Booking.com listing is one item long. That item is named `accommodations_search`.

*What the listing warns.* Directly below the tool list is this notice: "Only use plugins from developers you trust. Anthropic does not control which tools developers make available and cannot verify that they will work as intended or that they won’t change."

The notice sets out three limits on Anthropic's role:

- The choice of which tools to offer is outside Anthropic's control.
- Anthropic cannot verify that the tools will work as intended.
- Anthropic cannot verify that the tools will stay the same.

*How the warning bears on this plugin.* The tool `accommodations_search` falls under the notice like any other developer's tool. Its place on the listing does not mean Anthropic has confirmed how it behaves or that it will remain unchanged. The notice asks users to trust a plugin's developer before they use the plugin.